A technical writer named Amara asks Claude Code a question with the `/btw` command and gets back a tidy answer with a list and a code block. She wants it in the team wiki. Her habit is to drag the mouse across the terminal text, paste it, and then retype the formatting by hand.

A shortcut in `/btw` does this job for her. Claude Code 2.1.163 (June 4, 2026) added "c to copy" to that command. Pressing `c` copies the raw markdown answer to the clipboard, so the formatting is preserved when the text is pasted elsewhere.

On version 2.1.163 or later, Amara runs `/btw`, waits for the answer, presses `c`, and pastes into the wiki editor. The list markers and code fences arrive as markdown.